### `user_profile_ids` and other additions in Anthropic PHP SDK 1.18.0

`user_profile_ids` is a filter for listing workspaces that version 1.18.0 of the Anthropic PHP SDK added on 2026-12-07. Several other changes came in that release. Organization skills analytics gained `plugin_id`, workspaces gained the `storage_capacity_reached` error code, and the eligibility list methods on beta user profiles gained typed errors. As a performance improvement, the client also stopped running PHP autoloaders on built-in type names.